**So once I add Shopping by Supraise, Claude can just buy things for me in the chat, right?**

No. Nothing is bought inside Claude with the Shopping by Supraise plugin. Claude can find products and show them in the conversation, but you always review the purchase and pay for it on supraise.com. After you have paid, Supraise places the order with the retailer. The sequence therefore has three parts: the search takes place in the chat with Claude, the review and payment are done by you on supraise.com, and the order to the retailer comes from Supraise.